A coordinator about to split a migration across many files worried that each translator would separately reinvent how Python prints a quoted string. Amendment 10 of the run1-toml difference report, preserved in Anthropic's code-migration-kit-with-claude-code repository, targeted that risk.

The rulebook had no mapping for Python's `%r` formatting, so Translation A, the rulebook-guided TypeScript port of toml 0.10.2's encoder, had invented a helper called `_repr` to emulate it. The amendment proposed canonizing `_repr` as a shared, test-vectored helper with quote-selection rules and an escape table. Its fixture set would be the control-character vectors the report had verified; the inputs it tested included `'a\x01b'`, `'\x01'` and `'\x7f'`. The aim was that fan-out files, the further files translated across the migration, would not re-derive CPython repr semantics independently.